Squeezing a ten-row comparison and its footnotes onto one slide, a wealth management analyst asks how small the type in the grid and at the bottom of the page usually gets. The font size guidelines in `formatting-standards.md`, a reference of the Pitch Agent's pitch-deck skill in Anthropic's anthropics/financial-services repository, give typical values for both. Table headers are 10-12 pt and bold. Table body text is 9-11 pt in regular style. Footnotes are 8-9 pt and italic. All three are typical ranges, which the guidelines say to adjust based on template specifications. With no different sizes in his template, the analyst could set headers at 10 pt bold, rows at 9 pt and footnotes at 8 pt italic and remain within each range.